**Project log: one Claude API workload and its effort setting over time**

*Entry 1.* Caching, token hygiene and batching are done for our report-drafting service on the Claude API. The remaining levers, beginning with effort and budgets, buy lower cost with capability. The team agreed to apply them singly and check each one against our eval.

*Entry 2.* We ran an effort sweep, meaning the same sample requests replayed at each `output_config.effort` level on a model that exposes the parameter. A sweep can come out flat, steep or mixed. Ours was flat: the lower setting handles this workload, so we adopted it. A steep result would have justified the higher setting with a number.

*Entry 3.* We stored the sample requests and the outcome check where the sweep report says they live. The curve describes this workload on this model and no other pairing. A model migration, a major prompt change or a shift in workload each calls for another sweep.

*Entry 4.* Customers began sending longer, multi-source reports. That is a workload shift, so we swept again. This time the curve was mixed, with specific tasks flipping between levels. We listed them as candidates for two levers: re-running failures at higher effort, and raising effort only on the user turns that need it.

*Entry 5.* We migrated to a new Claude model. A teammate proposed keeping the effort level from Entry 4, and we declined. Defaults differ from model to model, and a level with the same name can carry a different token allocation on another model. The new sweep starts fresh from the new model's own default.